**Q: Two headaches from nf-core/rnaseq this week: one run barely aligned anything, and on another it couldn't work out the strandedness. Where would you start?**

The troubleshooting notes for nf-core/rnaseq 3.22.2 in the nextflow-development skill of Anthropic's Bio-Research plugin address both problems.

For a low alignment rate, they advise two checks: verify that the genome matches the species of the samples, and look at FastQC for adapter contamination.

When strandedness detection fails, the advice is to specify the value explicitly, and the notes give this parameter:

```bash
--strandedness reverse
```